**`Retain` reclaim policy and session volumes**

`Retain` is a Kubernetes storage class reclaim policy that changes what deletion accomplishes in self-hosted Claude Managed Agents. When the storage class behind a session's `/workspace` volume uses it, the volume's disk and the files on it outlast any deletion. That covers archiving or deleting the session, removing the object that owns the volume, and even uninstalling.